**`Two Claude Code config files exist`**

This message names two files and means Claude Code is using the first, so the contents of the second aren't in effect. The first is `.config.json`, an older name for `.claude.json`. The message opens like this:

```text
Two Claude Code config files exist: this run uses /home/you/.claude/.config.json, not /home/you/.claude.json.
```

It goes on to include a check for which file holds your setup. Once either of the two files is gone, the message stops.